Sketching a data model on a whiteboard, a developer at an aquarium-supply retailer needs to know how many boxes to draw. Her tool will keep the company's federated, non-human access to Claude in version-controlled configuration, and she is unsure which kinds of object it must track.

WIF administration on Claude Platform covers three kinds of object: service accounts, federation issuers and federation rules. Her model therefore needs three boxes, and her tool needs management code for each one.

Their management is described at `https://platform.claude.com/docs/en/manage-claude/wif-admin-api.md`, which belongs to the Admin API documentation for organization management. She can fetch it as Markdown and fill in each box from it:

```bash
curl https://platform.claude.com/docs/en/manage-claude/wif-admin-api.md
```